Planning for tournament season, the builder of a debate-practice app estimates cost and rate limit usage by summing `input_tokens` from each response. Since the app began reusing its long evidence packets between requests, that sum has collapsed to an implausibly small figure.

The field means something narrower once prompt caching is active on the Claude Messages API. `input_tokens` counts only the uncached tokens that come after the last cache breakpoint (the final `cache_control` marker), so it is typically far below the real input. Two other usage fields hold the remainder: `cache_read_input_tokens` for tokens retrieved from cache and `cache_creation_input_tokens` for tokens newly written to it.

```text
total_input_tokens = cache_read_input_tokens + cache_creation_input_tokens + input_tokens
```

The estimate should log all three fields and add them for the total. Keeping them broken out is critical for understanding both costs and rate limit usage.